**We swapped built-in fallback for a hand-written retry. What's now on us?**

*We needed custom logic after refusals, so we call the second model ourselves.*

Server-side and client-side fallback apply fallback credit (the cache discount on a refusal retry) automatically. With your own retry on the Claude Messages API, two jobs become yours. Send the `fallback-credit-2026-07-01` beta on both the first request and the retry, and copy `fallback_credit_token` from the refusal's `stop_details` onto the retry. In the Python SDK, where `response` is the refusal:

```python
retry = client.beta.messages.create(
    model="claude-opus-4-8",
    max_tokens=1024,
    cache_control={"type": "ephemeral"},
    messages=messages,
    fallback_credit_token=response.stop_details.fallback_credit_token or anthropic.omit,
    betas=["fallback-credit-2026-07-01"],
)
```

Send it to a permitted fallback model within 5 minutes. Some refusals carry no token, which is why the code falls back to `anthropic.omit`.